**Telling apart the ways a Claude Approvals classifier run ends without an answer**

A classifier run in Claude Approvals (public beta, Team and Enterprise plans) can finish with nothing for a rule to use, and the cause normally decides what the rule's condition sees. If the run never started, was broken off, or outlasted the time that the check waits, the condition gets `error`. If the run stopped by itself with no usable answer, as happens when it hits the time or cost limit of its `budget`, the condition gets `incomplete`.